**Sending unlike requests together**

A plain text question, an image to describe, a prompt with system instructions and a conversation with earlier turns do not need separate submissions. In the Claude Cookbook's October 8, 2024 tutorial, these four request types went into one batch through `client.beta.messages.batches.create(requests=batch_requests)` in the Anthropic Python SDK, where `batch_requests` was a list of the four request dictionaries. Each of them returned the status `succeeded`. The feature that handled this mix is the Message Batches API, built for asynchronous bulk processing of Messages requests.